**How can I check that Claude Code really hands out my plugin's older tagged release before I tell users it works?**

Reproduce the situation of a user who is outside your newest release's `engines` range:

1. Install a Claude Code version, v2.1.323 or later, that the earlier release supports and the newest release doesn't.
2. Add the marketplace from its git host.
3. Make sure the plugin isn't installed yet, then install it from your shell with your own plugin and marketplace names:

```bash
claude plugin install deploy-helper@your-marketplace
```

4. Look for text such as `Installed 1.4.0, the newest that works on your version`.

That text names the plugin release that was installed, so compare it with the earlier release you tagged.